**How do I get Claude's interim reports onto the user's screen while async tool calls are still running?**

Give Claude a send-to-user tool, meaning a tool of your own that delivers a message to the user. It helps because, on some models on the Claude API, text that precedes a tool call can return as a `thinking` block that's empty at the default `thinking.display`.

The setup has two parts:

- Declare the tool in `tools` on the first request, just as you do with the wait tool (`wait`), which Claude calls to hold for running calls.
- Instruct Claude in the system prompt to use the tool for these reports, and to reply in ordinary text when no call is running.

Anthropic's Prompting Claude Fable 5 guide has a sample tool, which isn't specific to that model.